**Why does my new connector have a different name from the one I typed in Claude Code?**

That happens when the address you passed to `claude mcp add --web` belongs to a verified listing in the Anthropic Directory (claude.ai/directory), the catalog of reviewed connectors. In that case Claude Code tells you to click **Connect** on claude.ai, and the resulting connector, meaning the MCP server on your claude.ai account, is named after the listing. The name from your command line isn't used.

This describes the flow on Pro, Max, and Ultra plans, which need Claude Code v2.1.330 or later and a claude.ai login. On Team or Enterprise (v2.1.332 or later), a verified listing that your organization hasn't added shows a **Request** button or a note on who can add it.